**Q: A colleague told me the Restream plugin for Claude has no analytics or transcripts, just scheduling. True?**

That is mistaken. The tool list on Restream's Claude marketplace listing includes two event analytics tools and two transcript tools. On the analytics side, get_event_analytics_messages and get_event_analytics_viewers cover messages and viewers for an event, as their names indicate. On the transcript side, get_event_transcript retrieves an event's transcript, and list_event_transcriptions lists an event's transcriptions. Scheduling is one part of the plugin, which also handles clips, chat history and recordings.